**API key for a preserved-thinking replay**

The API key used to replay captured Claude API conversations must come from the same organization as the capture. A dedicated key or workspace inside that organization is ideal. The replay tests preserved thinking, the check on models such as Claude Fable 5.2 that ties thinking blocks to the conversation that produced them. A capture sent with another organization's key is not diagnosed, so the run teaches nothing about how the harness edits its history.